Before launching a warehouse-inventory chatbot, a developer writes a quick smoke test. It sends one message per client to Claude Models on Google Cloud (Google managed), with the client's stored identifier in the `anthropic-user-profile-id` header. Any call that succeeds gets the identifier marked as verified.

The test proves less than it seems to. The header carries the ID of a user profile, which attributes requests to an end customer. This platform returns a `400` for a malformed ID, but a successful response gives no confirmation that the ID matches a user profile belonging to the developer's organization. Amazon Bedrock has the same limit. The "verified" mark should therefore be dropped. The chatbot should instead send only IDs of user profiles that the company created, and only from Google Cloud projects linked to the organization that creates those profiles.